**Custom tools in Claude Managed Agents**

Custom tools are the Claude Managed Agents (beta) counterpart of user-defined client tools in the Messages API. You specify the available operations and what each returns, while Claude determines when and how to call them. Execution stays with your application, since Claude does not run a custom tool itself. During a session, Claude emits a structured request, your code performs the operation, and you return the result to the session so that the task can continue.